The `effortLevel` setting and the `CLAUDE_CODE_EFFORT_LEVEL` environment variable both configure the Claude Code effort level, meaning how many resources the model spends, for the current and future sessions. In the settings file, `effortLevel` accepts `low`, `medium`, `high` or `xhigh`:

```json
{
  "effortLevel": "high"
}
```

The environment variable accepts a level name or `auto`.